`cma-api.md` is the API reference file inside launch-your-agent, a Claude Code skill from Anthropic that helps a technical founder build on Claude Managed Agents (CMA). One of its instructions concerns the Console, the web interface at platform.claude.com. Claude is told to paste Console links proactively whenever something is ready to review. The file notes that deep links work, so the link should point to the specific object that just became reviewable, such as an agent, a deployment or a session, and not only to the list page.